**How do I ask the Claude Code Analytics API for a whole week, or for hourly numbers?**

A single request gives you neither. The Claude Code Analytics API aggregates data by day, and each request returns metrics for just the one day named in the `starting_at` query parameter. The value is a UTC date in YYYY-MM-DD format, and the parameter is required:

```bash
curl "https://api.anthropic.com/v1/organizations/usage_report/claude_code?starting_at=2025-09-08" \
  -H "anthropic-version: 2026-10-21" \
  -H "x-api-key: $ANTHROPIC_ADMIN_KEY"
```

That call, made with an Admin API key, reports on September 8, 2025 only. To cover a week, query each of the seven dates separately by changing `starting_at`, then combine the results in your own code.